**I searched the Anthropic Go SDK for a dedicated "submit tool output" method on Managed Agents sessions and came up empty. What am I missing?**

The result travels as an event. Claude Managed Agents sessions accept it through the beta `Events.Send` method, with the `OfUserCustomToolResult` variant filled in:

```go
_, err = client.Beta.Sessions.Events.Send(ctx, session.ID, anthropic.BetaSessionEventSendParams{
    Events: []anthropic.BetaManagedAgentsEventParamsUnion{{
        OfUserCustomToolResult: &anthropic.BetaManagedAgentsUserCustomToolResultEventParams{
            CustomToolUseID: "sevt_abc123", // ID of the agent.custom_tool_use event
            Content: []anthropic.BetaManagedAgentsUserCustomToolResultEventParamsContentUnion{{
                OfText: &anthropic.BetaManagedAgentsTextBlockParam{Text: "All 42 tests passed."},
            }},
        },
    }},
})
if err != nil {
    panic(err)
}
```

Make this call only once you've looked at `evaluated_permission` on the `agent.custom_tool_use` event, which is how the agent requests your tool. If it's `ask`, confirmation comes before the tool runs. If it's `deny`, skip both the run and the answer.